**Uploading genomic data files to Claude**

Claude's chat interface offers two ways to upload genomic data files, such as CSV or TSV files of differential expression results or normalized counts. The first is the (+) button in the chat bar, which lets the user browse through their files. The second is to drag and drop the files into the chat box area. After the upload, Claude can use the files for computational analysis and for generating visualizations.